# Code review: resetting options on a Managed Agents deployment

**Context.** A script updates a scheduled deployment, the Claude Managed Agents resource (beta, header `managed-agents-2026-04-01`) that starts agent sessions on a cron schedule. It should remove the per-run budget and turn off async tools. The proposed update body is:

```json
{ "budget": null, "async_tools": null }
```

**Comment 1: the two fields treat `null` differently.** Sending `"budget": null` is the correct way to clear the budget. For `async_tools`, a `null` gets a 400 error, and the off state is the explicit value `{"type": "disabled"}`. The corrected call in the Python SDK is:

```python
client.beta.deployments.update(
    deployment.id,
    budget=None,
    async_tools={"type": "disabled"},
)
```

**Comment 2: removing the budget is reversible.** The author worried that the cap could never be restored. Unlike a session, a deployment accepts a new budget after the old one has been removed.

**Comment 3: sessions in progress are unaffected.** Budget changes on a deployment reach only runs started later. A running session holds on to the cap it began with, and adjusting it means changing the session directly. The `async_tools` value is also copied into each session at startup, so the new setting takes hold at the next run.

**Comment 4: re-enabling can fail.** A follow-up that sends `{"type": "enabled"}` should handle a 400 error. The API checks the agent's models at the moment async tools are switched on, and again whenever the agent is changed while they are on. It rejects the request if a model lacks support. The follow-up should also account for the runtime and token costs that async tools can add to each run.